**Q: While cleaning up a pull request I found `.thinking(ThinkingConfigAdaptive.builder().build())` on our Claude Opus 5.6 call. Does deleting that line change anything?**

No. Claude Opus 5.6, Claude Sonnet 5.6 and Claude Opus 5.5 always have thinking on, so a Java SDK request that omits `.thinking(...)` is equivalent to one that sends `ThinkingConfigAdaptive`, the mode where Claude decides when and how much to think. One caution: if the line also carries `.display(ThinkingConfigAdaptive.Display.SUMMARIZED)`, keep it, because thinking text is empty by default on these models.

Depth of thinking is steered through effort, which defaults to `medium` on all three:

```java
MessageCreateParams params = MessageCreateParams.builder()
    .model("claude-opus-5-6")
    .maxTokens(16000L)
    .outputConfig(OutputConfig.builder().effort(OutputConfig.Effort.XHIGH).build())
    .addUserMessage("Review this migration plan.")
    .build();
```